**Finding a new classifier's first answer**

Five minutes should pass between merging a Claude Approvals classifier (its definition plus the rule naming it) and trying it out. The trial pull request must not be a draft, and it must touch a file that the rule's `paths` patterns match. Then look for the classifier's line. In Claude's comment it sits under **Classifier results**. In the summary of the Claude Approvals check it sits under **Advisory classifiers (not counted toward this verdict)**. The feature is a public beta for organizations on Team and Enterprise plans.